**How the knowledge wiki quickstart cuts the cost of repeat questions**

The knowledge wiki quickstart works in two phases. First it distills a document corpus into a knowledge wiki, a step performed one time. After that, it answers repeated questions from the wiki at a fraction of the cost. It is built on Claude Managed Agents (beta) and is found at `managed-agents/knowledge-wiki` in the `anthropics/claude-quickstarts` repository on GitHub.